**After I update a workspace through the Claude API, what do I get back? Just an OK, or the whole record?**

You get the whole record. A successful call to the Update Workspace endpoint, `POST /v1/organizations/workspaces/{workspace_id}`, returns HTTP 200 with a Workspace object. Anthropic's example response has eleven top-level fields: `id`, `archived_at`, `compartment_id`, `created_at`, `data_residency`, `display_color`, `external_key_id`, `name`, `tags`, `type` and `user_profile_id`.

Six of them match parameters that the request body accepts: `data_residency`, `display_color`, `external_key_id`, `name`, `tags` and `user_profile_id`. In the example, a request that sends `"name": "Workspace Name"` and `"display_color": "#6C5BB9"` receives a Workspace object showing those same values. The other five, `id`, `archived_at`, `compartment_id`, `created_at` and `type`, appear in the response and are not body parameters.